An auction house's lot-description writer runs in a Claude workspace that the developer is about to release from the company's bucket by script. He wants to know in advance what could make the call bounce.

The bucket is customer-owned storage for Enterprise Frontier Safeguards (EFS, in beta), and two things can block an Admin API detach. The first is the organization's policy. If it requires customer-owned storage, or requires Anthropic Human Review to be off, the detach can return `workspace_policy_violation`, so the policy has to change before the request goes out. The second is the review setting: Anthropic can refuse a detach that leaves Anthropic Human Review off. For that reason, the `inference_data_privacy` value turns review on in the same request, shown here in Python:

```python
inference_data_privacy={
    "safeguards_storage": {"type": "internal"},
    "human_review": {"type": "enabled"},
},
```

The update also passes `betas=["efs-2026-10-01"]`.